**Q: A colleague warned me that if a Claude Code mod calls `$.agent.spawn` in `session.start`, a worker crash makes it start the subagent twice. Is that still true?**

That was the behavior before Claude Code v2.1.292. In those versions, when Claude Code loaded a mod's module again and the fresh copy's `session.start` hook ran, a `$.prompt.submit`, `$.command.run`, or `$.agent.spawn` call it had already made ran a second time. The prompt was submitted twice, the command was run twice, or the subagent was started twice.

From v2.1.292, the repeated call resolves with the result of its first run, and Claude Code reports it with a line containing `its session.start ran again in a fresh copy`. Your colleague's warning still applies to versions older than v2.1.292.